Every morning, a university's reporting script lists exactly 100 Claude projects, although the research office knows there are more. Lindiwe, who maintains the script, makes one request and stops.

The Claude API's Get Project Usage endpoint (`GET /v1/organizations/analytics/projects`, Claude Enterprise plan, `read:analytics` scope) is paginated, and 100 is the default `limit`. Each response has a top-level `next_page` field holding an opaque cursor, a string to pass back unchanged. She sends it in the `page` query parameter of the next request:

```bash
curl -G https://api.anthropic.com/v1/organizations/analytics/projects \
    --data-urlencode "page=$NEXT_PAGE" \
    -H 'anthropic-version: 2026-10-21' \
    -H "Authorization: Bearer $ANTHROPIC_API_KEY"
```

She repeats this until `next_page` is null, which means no more results remain. Grouped responses paginate the same way.